Testing her Claude Code plugin on a Windows laptop, Fatima notices that one configuration receives a path like `C:/Users/you/...` while a hook on the same machine receives backslashes. She wonders which form her script should expect.

On Windows, the slash style of Claude Code's plugin path variables (`${CLAUDE_PLUGIN_ROOT}`, `${CLAUDE_PLUGIN_DATA}` and `${CLAUDE_PROJECT_DIR}`) depends on where they are substituted. Most substituted paths use forward slashes. Two cases keep native backslashes: an exec-form hook, and a hook that runs through PowerShell.

The PowerShell case can apply without the author choosing it, because PowerShell is the default shell on Windows when Git Bash isn't installed. Fatima's test laptop has no Git Bash, which explains the backslashes her hook sees.